A data analyst inherits an older Python server built with FastMCP, one of the most popular Python SDKs for the Model Context Protocol (MCP). A teammate's notes mention this error, raised when a tool was declared as returning a list:

```python
raise ValueError(
    f"Output schemas must represent object types due to MCP spec limitations."
)
```

SEP-2106, an MCP proposal created on 2026-01-06 and now Final, cited that message as evidence against the object-only output restriction. It described FastMCP's workarounds at the time: a `_WrappedResult` dataclass wrapped non-object returns, and a custom `x-fastmcp-wrap-result` extension enabled client-side unwrapping. Both SDK and client needed matching wrap/unwrap logic.

The proposal removes the protocol-level cause by letting `outputSchema` be any valid JSON Schema 2020-12 and `structuredContent` any conforming JSON value. Servers returning arrays or primitives MUST also emit the serialized JSON in a `TextContent` block for older clients.